**Keeping a scheduled task intact when importing**

Every Monday a scheduled task compiles Hannah's event bookings from a folder of spreadsheets. Her company is leaving the third-party Claude app, and she has started writing down the folders and her instructions so that she can rebuild everything.

The import from Claude (third-party) in Claude Desktop carries much of this. Version v2.42304.0 (2026-10-15) improved it so that copied scheduled tasks keep their files and folders.

Two more improvements depend on conditions: device management must have turned the import on, and no HIPAA restriction can apply. Where both hold, Settings > Import offers Hannah's instructions for Claude and Cowork, and her tasks keep their tool approvals for local MCP servers that are unchanged.